Running a small tutoring business, Omar wants his homework-help agent to have somewhere to jot down notes and read them back during its work. He asks his developer what that place is and how the agent reaches it.

The developer points him to the Anthropic Terraform provider's documentation for the `anthropic_beta_memory_store` data source. It defines a `memory_store` as a named container for agent memories, scoped to a workspace. The agent reaches a store when the store is attached to a session through `resources[]`. Attaching it mounts the store as a directory, and the agent can both read and write in that directory.

For Omar's agent, the developer will take a store in the business's workspace and attach it to the session via `resources[]`. The provider is in public beta, so breaking changes may require updates to the configuration.